At a game studio, Felix maintains a weekly digest of Claude settings changes. It has a single row called "feedback on responses", and two administrators now disagree about its value: one is thinking of the Workbench, the other of Claude.ai.

Both may be right, because the Compliance API activity feed tracks completion feedback separately for each product. In `claude_organization_settings_updated` activities returned by `GET /v1/compliance/activities`, the `updates` array uses `workbench_completion_feedback_enabled` for the Workbench setting and `claude_ai_completion_feedback_enabled` for the Claude.ai setting. Each has `current_value` and `previous_value` as booleans or null. Felix splits his row in two with a Python lookup:

```python
LABELS = {
    "workbench_completion_feedback_enabled": "Workbench completion feedback",
    "claude_ai_completion_feedback_enabled": "Claude.ai completion feedback",
}
```

Matching each entry's `type` against these keys shows which product's setting was changed.